Chloé added a log line to her code-fetching script to record whether each Claude Code cloud session came from the web, the desktop app, or a phone. Under `set -u`, some sessions now stop with `unbound variable`.

In the `checkout` lifecycle hook of a Claude Code self-hosted environment (public beta on Team and Enterprise plans), `CLAUDE_RUNNER_CLIENT_PLATFORM` names the client surface that created the session, such as `web_claude_ai`, `desktop_app`, or `ios`. It requires Claude Code v2.1.229 or later and is unset when the session has no recorded or recognized surface, so she should give it a default:

```bash
echo "surface: ${CLAUDE_RUNNER_CLIENT_PLATFORM:-}"
```

She may also notice `GIT_CONFIG_COUNT`, `GIT_CONFIG_KEY_n`, and `GIT_CONFIG_VALUE_n` in the hook's environment. From Claude Code v2.1.280, the runner sets these to fix git settings for the git the hook runs.